Adding the `claude-pr-steward-watching` label or commenting `@claude steward` resolves two failed starts of PR Steward, the Claude Code feature for GitHub pull requests. A plain retry by either method answers the comment `Claude PR Steward couldn't start, so it isn't watching this pull request`. In the other case it matters who asks: the label or command has to come from someone with write access when the comment says `PR Steward didn't start: only someone with write access`.